The operations manager of an online shop worries that capturing "how the old system behaves" might mean placing real orders or hitting the live payment provider. The `modernize-transform` command in the Code Modernization plugin limits where Claude may record baselines, the reference outputs of the old system. They come from legacy code running on the local machine, or from a test environment the person named.

Claude is told never to call a production or third-party service, register an account, or send or change real data to record a baseline. There is one exception: the person approved that exact target in the plan. In that case the plan must say which calls will be made and which of them write. The manager can therefore read the plan before approving it and refuse any call that touches live systems.